**Q: I created an Anthropic MCP tunnel in the Console and generated my certificates, but the tunnel isn't listed when I build an agent. What did I miss?**

Check whether the certificate authority (CA) is registered. In the `/create-docker-mcp-tunnel` command from the mcp-tunnels plugin (anthropics/claude-plugins-official), this is a Claude Console action only you can perform. Open the tunnel's detail page, scroll to **Certificates**, choose **Add certificate**, and upload `data/ca.crt` from your deployment directory. Pasting the contents also works, and this prints them for copying:

```bash
cat data/ca.crt
```

Once a certificate is registered, the tunnel's status flips to **Active**. Until then, the tunnel does not appear in the agent picker. The command has Claude wait for you to confirm the Active status before it continues.